Nadia is configuring an AWS load balancer for her team's Claude Code traffic. Streamed responses sometimes go quiet, and she is tempted to push the connection's inactivity limit to an hour so that nothing gets cut off.

In front of a Claude apps gateway, the load balancer's idle timeout has to be longer than the gateway's keepalive interval. A default such as the ALB's 60 seconds is enough to keep a quiet stream open, so Nadia can leave it alone.

The keepalive is a server-sent events (SSE) `ping`. On every upstream (the provider the gateway sends requests to) except `provider: anthropic`, the gateway writes one after about 15 seconds of silence, and on `provider: anthropic` it passes through the Anthropic API's own pings. Gateways older than v2.1.229 stay silent on the non-`anthropic` upstreams, so those need an update or a raised timeout.